**Q: Every time someone asks what a workspace is capped at, I open the Rate limits page in the Claude Console and read it off. Do I have to keep doing this by hand? And are changes Console-only too?**

No on both counts. The Rate Limits API, which belongs to the Claude Platform Admin API, returns the rate limits configured for your organization and for its workspaces, and it's the same information that the Console's Rate limits page displays. On the write side, it lets you set a workspace's rate limits and clear them again. Because these are Admin API endpoints, they need Admin API credentials, such as a Console Admin API key. A key scoped to a single workspace won't work.